An escape-room company's booking agent talks to a vendor that expects the key in a header on some endpoints and in the posted payload on others. To say "no restriction", the developer's provisioning code sent this and received a 400 error reading "omit the field instead":

```json
"injection_location": null
```

In Claude Managed Agents (beta), `injection_location` controls whether an `environment_variable` vault credential's placeholder is replaced with the real secret in request headers, the request body, or both. Both locations are enabled when a create request has no `injection_location` object at all. An explicit `null` isn't treated as absent: it is rejected for the object itself and for either `header` or `body`. The fix is to drop the key from `auth` entirely. The response then reports both fields with their resolved values, `header` and `body` each true. These credentials don't yet work with self-hosted sandboxes.